`scheduled_task_id` records which Cowork scheduled task's run started a remote session in the Compliance API, available to Claude Enterprise organizations. A value looks like `trig_01HnRsTuVwXyZaBcDeFgHjK7`, and the task that it identifies might no longer exist. A `null` value means that no task is recorded; a task may still have started or run in the session. The task's name and schedule are not carried in any session field.